**What does Anthropic's founder's playbook offer for the Launch stage?**

An operating system for running the company at that point. "The founder's playbook: Building an AI-native startup," which Anthropic published on May 14, 2026, includes what Anthropic describes as "A Launch-stage operating system that replaces founder attention with agentic workflows." The idea is that workflows carried out by AI agents take over work that would otherwise need the founder's attention. Launch is the third of the playbook's four core startup stages, coming after Idea and MVP and before Scale.